Lena, who automates reports for a logistics team, asked Claude Code to run a very long shell command. It was stopped, and when she goes to approve it in the terminal, the entry won't accept her approval and reads `This row can't be approved here`.

The entry is on the **Recently blocked** tab of `/permissions`, which lists actions stopped by auto mode, the Claude Code mode in which a classifier checks tool calls in place of routine permission prompts. An action can't be approved from that tab when its row can't show all of its command or input.

If Lena intended the action, she closes the dialog and tells Claude so in her next message, and Claude may try it again. To read the call first, she can find it in the conversation and press `Ctrl+O` to open the transcript viewer if it appears shortened.